Days before opening weekend, a ski resort's developer drafts a minimal Terraform block for the company's Slack workspace, where staff already adjusted Claude's settings. He figures that a bad first run can simply be rolled back.

It can't. When a Claude Tag channel or workspace is already set up, the first `terraform apply` of its resource clears every stored setting that `settings` leaves out, and those settings can't be restored. The clearing can also turn Claude on or off. This holds for both `anthropic_beta_claude_tag_slack_workspace` and `anthropic_beta_claude_tag_slack_channel` in Anthropic's Terraform provider.

He has two safe routes. He can write each setting that he wants to keep into `settings`, or he can import the workspace, which keeps its stored settings. Both resources use the Claude Tag API, which is in beta and open only to Claude Enterprise organizations.